**Two costs of rewriting an earlier turn**

Changing a message that sits earlier in a Claude API conversation has two possible consequences. Cached processing is lost from the edited turn onward, and recent models with support for preserved thinking may reject the request outright. Both are avoided by growing the `messages` list only at its end and leaving prior turns as they were sent. When an application has to give the model a new system instruction after the conversation has begun, the cache-friendly tool is a mid-conversation system message appended at the end. This append-only habit is what keeps prompt caching working across turns.